supersql-data-files is a skill in the Supersql plugin for Claude that covers asking CSV, Excel, Parquet and JSON files questions in SQL. Its listing names five tasks: adding a file, seeing its columns, answering a question from it, joining two files, and getting the result as another kind of file.